A recipe blogger wonders whether readers still click through to his site from the AI-written answers Google now shows, and how many searchers type the blog's name versus a dish they want to cook. The Windsor.ai for Organic Traffic plugin in the Claude marketplace addresses both questions, according to its listing. It shows Google Search Console clicks, impressions, CTR (click-through rate) and position, broken down by query and by page. It also shows branded and non-branded queries, which separates searches for his blog's name from general ones. For the first question, the listing says the plugin shows clicks from Google's generative AI features and names three of them: AI Overviews, AI Mode and Discover. The data reaches Claude through Windsor.ai once the plugin is added.